Reference custom tool loop is the name of the async Python pattern recommended for production-grade Claude Managed Agents clients. Its intended use is a client that real users depend on, where a custom tool call can require approval or can run for more than 325 seconds. Under those conditions it is the place to start, ahead of the simple synchronous streaming loop, which cannot cope with dropped streams or restarts and stops on a tool error or a failed send.